**We've connected our archive of past consents. How does the claude-for-legal written-consent skill choose which one to build on?**

With a consents repository connected, Step 2 of the skill in Anthropic's corporate-legal plugin tells Claude to look for the closest prior consent. The search uses a keyword for the action type, for example "officer appointment", "equity grant" or "bank authorization". Claude returns the most recent matching consent. If several close matches exist, it instead reports how many it found, lists each with its title or description and its date, and asks: "Which one is closest to what you need? Or should I use the most recent?"